A teacher who names a state framework, for example TEKS, SOL, OAS, CA or MA, should get a math check anchored to that framework's codes instead of a CCSS stand-in. The k12-check-for-understanding skill in anthropics/k12-teacher-skills handles this case by telling Claude to include the state when it looks the standard up in the Learning Commons Knowledge Graph, passing `jurisdiction="<state>"` to `find_standard_statement`.